**What's a "Claude Consumption Unit"? Came across it while budgeting for Claude Platform on AWS.**

It is the unit in the platform's pricing: Claude Platform on AWS, the Anthropic-operated way to use Claude through your AWS account, is priced with Claude Consumption Unit rates. You can find those rates on Anthropic's pricing page, under Claude Platform on AWS pricing:

https://platform.claude.com/docs/en/about-claude/pricing#claude-platform-on-aws-pricing

For your budget, pair those rates with two other places. The Claude Console, which you enter through the AWS Console, displays usage and cost, and AWS Marketplace handles the subscription and billing. If you negotiated a discount on Amazon Bedrock, don't assume it reduces these costs, because such discounts don't transfer automatically between the two offerings.